Testers of a grant-writing assistant complain that a drafted paragraph lands all at once after a long silence. The assistant runs on Claude Managed Agents, and its client only displays text when the finished `agent.message` event shows up on the session's event stream.

Event deltas address this. Since June 30, 2026, a Managed Agents session event stream has been able to preview an agent message as it is generated. The behavior was opt-in: the client added the `event_deltas[]` query parameter to this request.

```
GET /v1/sessions/{session_id}/events/stream
```

With the parameter present, `event_start` and `event_delta` events carried the message's text during generation, and the complete `agent.message` event followed them. The developer paints the preview text into the draft pane as those events come in, then replaces it with the full message when `agent.message` arrives.